**Equal-value exchange in the TRES Finance swap repricing skill**

The TRES Finance plugin for Claude Code, published in the GitHub repository anthropics/claude-plugins-community, includes a skill named tres-asc845-swap-reprice-skill. Its job is to reprice the legs of swap transactions in TRES Finance under ASC 845 (Nonmonetary Transactions) so that swap clearing accounts net to zero.

A swap has two kinds of legs. The outflow is the asset surrendered, and the inflow is the asset received. When the fiat values recorded for the two sides differ, the clearing account keeps a residual. The skill resolves this by applying equal-value exchange. In a simultaneous swap, it treats the fair value of the asset given up as the best evidence of the fair value of the asset received. The adjustment therefore runs in one direction: inflow legs are repriced to match outflow legs.

Repricing happens per parent transaction. The skill calculates the difference between total outflow fiat and total inflow fiat, then distributes that difference across the inflows in proportion to their token amounts. This keeps the original pricing as a base and makes the minimum adjustment needed.

A swap with a single inflow has nothing to distribute among, so the skill sets the new value directly. With one outflow and one inflow:

```
inflow.newFiatValue = outflow.fiatValue
```

With many outflows and one inflow:

```
inflow.newFiatValue = sum(outflow.fiatValue for each outflow)
```

In both cases the inflow ends at the same fiat value as everything surrendered in that transaction.